**Q: Model string for Haiku 4.5 on AWS? And on Microsoft's platform?**

AWS has three answers, depending on how you reach Claude Haiku 4.5, and Microsoft Foundry has one:

| Platform | Claude Haiku 4.5 model ID |
| :---- | :---- |
| Amazon Bedrock | `anthropic.claude-haiku-4-5` |
| Amazon Bedrock, `bedrock-runtime` endpoint | `global.anthropic.claude-haiku-4-5-20251001-v1:0` |
| Claude Platform on AWS | `claude-haiku-4-5` |
| Microsoft Foundry | `claude-haiku-4-5` |

The `bedrock-runtime` endpoint is the one that serves the InvokeModel and Converse APIs, and it takes the long Bedrock-style ID with the date and version suffix. Claude Platform on AWS and Microsoft Foundry share the short name with no `anthropic.` prefix, so check which AWS offering your account uses before copying a string.